**Q: My skill pulls in a PyPI package fine in the Claude app. Will it install the same way when I use the skill through the API?**

It won't. Claude and Claude Code can install packages from the standard repositories, PyPI for Python and npm for JavaScript, when they load a skill. API Skills, meaning skills used through the Claude API with the code execution tool, cannot install additional packages at runtime. Every dependency has to be pre-installed in the container already.

Before moving a skill to the API, then, check that each package its scripts need is one the container has pre-installed. Skills are in beta both for Claude Code users and for API users using the code execution tool.